**The subagent panel after a successful run**

The subagent panel sits below the prompt input in Claude Code. When a background subagent finishes successfully, Claude Code removes its row from the panel immediately. Except in screen reader mode, the footer then shows `/tasks to see subagents` for 30 seconds. During those 30 seconds, run `/tasks` and press `Enter` on the subagent to open its transcript.